**Merging of consecutive `user` messages and async results**

Message merging on the Claude API means that `user` messages sent in a row are treated as one. For async tools, whose calls receive a running result and then later results, this has a consequence: a second `user` message doesn't keep two results for the same call apart. Only a response from Claude does that. When a result becomes ready while a request is in flight, it goes in the message that follows the response to that request.